**Checklist: before building a report on Claude Tag proxy rules**

Work through these points before turning Activity Feed data into a report on Claude Tag access. The Claude Tag API is in beta for Claude Enterprise organizations, and the feed holds changes only for periods when the Compliance API was on. A proxy rule is a domain entry, or the hosts and paths that get a credential in a Claude Tag Bundle.

- [ ] **One parser covers both kinds of rule.** `ccr_agent_proxy_rule_created` and `ccr_agent_proxy_rule_updated` use `hosts`, `ports`, `methods`, `hosts_truncated`, `ports_truncated`, `path_pattern_count` and `action` for domain entries and for credentials alike. Adding a credential records a rule event as well as `ccr_agent_proxy_credential_created`, so don't count every rule event as a domain entry.

- [ ] **Labels are mapped from the feed's values.** The "Allowed" column counts `action` values of `allow`. The "Blocked" column counts `deny`, which is how a block entry is reported. The word "block" isn't a value. Give `require_approval` a third column.

- [ ] **The encryption key status is known.** An empty `methods` field normally marks an entry that matches all methods. For an organization that uses a customer-managed encryption key, or couldn't be checked for one, the field is empty on every change, and printing "all methods" would be unsupported.

- [ ] **Path text has its own collection step.** Rule events don't contain it. Plan to read each domain entry or credential for its current paths.

- [ ] **Someone can open claude.ai for read-only credentials.** Their paths are visible only there. Reading such a credential or comparing its events won't fill that column, so mark it for manual entry.